Suppose the Anthropic Terraform provider block has `platform = "bedrock"` and its `aws_region` is one where your AWS account doesn't have Claude Managed Agents, or its `workspace_id` points to a nonexistent Amazon Bedrock project. A run that tries to read or delete a resource then halts and keeps that resource in state. The message it prints is `Cannot tell whether the resource exists`.